At a building meeting, a union representative named Priya proposes a staff AI workshop, and a colleague pushes back: "Who wrote this? Is it just a tech company telling teachers what to do?" Priya wants an accurate answer before she recommends any material.

She can point to the origins of AI Fluency for pK-12 Train the Trainer on Claude Academy. Two organizations created the course in partnership. One is Anthropic, a frontier AI safety company and the maker of Claude. The other is the American Federation of Teachers (AFT), a union of professionals in education, healthcare, and public service. The course describes itself as built by educators, for educators. Priya can tell her colleague plainly that an AI company is one partner and the AFT is the other.